**Comparison: operations on an existing Jira Cloud issue**

The `jira-api` skill in Anthropic's claude-tag-plugins repository documents several ways to act on an issue that already exists. In the paths below, `{keyOrId}` is the issue's key or id.

| Purpose | Call | Detail |
|---|---|---|
| Read | `GET /rest/api/3/issue/{keyOrId}` | Params `fields`, `expand`, `properties` |
| History | `GET /rest/api/3/issue/{keyOrId}/changelog` | Paged; alternative to `expand=changelog` |
| Update | `PUT /rest/api/3/issue/{keyOrId}` | `204` on success |
| Delete | `DELETE /rest/api/3/issue/{keyOrId}` | `deleteSubtasks=true` if it has subtasks |
| Archive | `PUT /rest/api/3/issue/archive` | Premium feature |

**Setting versus operating.** An update body can use `{"fields":{...}}` to set values, `{"update":{...}}` to apply operations, or both. Adding one label and removing another is an operation:

```json
{"update":{"labels":[{"add":"x"},{"remove":"y"}]}}
```

**Deleting versus archiving.** Deletion names the issue in the path, whereas archiving names issues in the body, as in `{"issueIdsOrKeys":["PROJ-1"]}`.

**Adding versus removing a watcher.** The path `/rest/api/3/issue/{keyOrId}/watchers` supports GET, POST and DELETE, and the last two pass the user differently. POST sends a bare JSON string holding the user's `accountId`. DELETE has no body and receives the user as the query parameter `?accountId=...`.

**All properties versus one.** Entity properties are arbitrary JSON attached to an issue. `GET /rest/api/3/issue/{keyOrId}/properties` lists them, while `/rest/api/3/issue/{keyOrId}/properties/{key}` reads, writes or deletes a single property through GET, PUT or DELETE.